Two omissions in a vendor's Data Processing Agreement get specific handling in the controller-side review of `dpa-review`, a skill in the privacy-legal plugin of Anthropic's claude-for-legal repository. Where there is no breach notification timeline, Claude is to research the applicable regulatory floor and require the team's playbook position. Where there is no deletion commitment, Claude is to require the playbook position on deletion together with certification on request.